The `compaction` block is the content block that holds a conversation summary in the Claude Messages API. Threshold compaction, a beta feature enabled with the `compact-2026-01-12` header and a `compact_20260112` edit, produces it when input tokens reach the trigger threshold. It sits at the start of the assistant response's `content`, ahead of normal blocks such as `text`:

```json
{
  "content": [
    {
      "type": "compaction",
      "content": "Summary of the conversation: The user requested help building a web scraper..."
    },
    {
      "type": "text",
      "text": "Based on our conversation so far..."
    }
  ]
}
```